**Visible versus silent updates from an MCP widget**

When a user clicks a contact in an in-chat picker, the widget needs to tell Claude, and it usually does so by adding a user message to the conversation. Other state is worth passing along without putting anything on screen in the chat. The ext-apps `App` class covers each case, according to the `build-mcp-app` skill in the `mcp-server-dev` plugin. Silent state goes through `app.updateModelContext({...})`, and a visible selection goes through `app.sendMessage`:

```js
app.sendMessage({
  role: "user",
  content: [{ type: "text", text: `Selected contact: ${c.id} (${c.name})` }],
});
```